A museum's exhibits coordinator, Helena, already has an agent note saved at `/notes`. She tries to add another at `/notes/todo.md`, and the request is refused even though nothing exists at that exact location.

The beta Memories API for Claude Managed Agents answers with HTTP status 409 and `BetaManagedAgentsMemoryPathConflictErrorObject`, whose type is `"memory_path_conflict_error"`. The error appears when a memory is created or renamed and the given path is either already used by another memory or overlaps another memory's path.

Overlap is what caught Helena. Two paths overlap when one is an ancestor of the other, and `/notes` is an ancestor of `/notes/todo.md`. The rule works in both directions: with a memory at `/notes/todo.md`, creating one at `/notes`, or renaming one to it, would produce the same error.